Samir supports developers whose traffic passes through a company proxy. One of them sends a screenshot of Claude Code showing a block of raw web markup where an error should be, and another reports a short title with no number attached.

Both symptoms match versions of Claude Code before v2.1.281. When a proxy, load balancer, or gateway answered with an HTML error page, those versions dropped the status code if the page had a title and printed the raw markup if it had none.

From v2.1.281, the message shows the status code together with the page's title:

```text
API Error: 502 Bad Gateway
```

For a page with no title, Claude Code shows the status code and its standard name instead. Samir can have both developers run `claude --version` and update to v2.1.281 or later to get readable codes.